**Plugin marketplace (Claude Code)**

A marketplace in Claude Code is a catalog of plugins. Claude Code fetches the catalog from one of three kinds of location: a git repository, a URL, or a local path. Registration is the step that makes a marketplace usable. After a marketplace has been registered on a machine, Claude Code on that machine can install the plugins it lists. Administrators can register one across an organization with the `extraKnownMarketplaces` key in managed settings.